The `/write-query` skill in Anthropic's Data Analyst plugin tells Claude to tailor each query to the user's SQL dialect. That means applying dialect-specific syntax and functions, including the appropriate date functions, string functions and window syntax, and the skill points to the `sql-queries` skill for details. Claude is also to note any dialect-specific performance features, with Snowflake clustering and BigQuery partitioning given as examples.